Preventing mismatches between what the frontend expects and what the backend provides depends most on one part of a build plan, according to the template in Anthropic's archived long-horizon coding agent demo. That part lays out the `shared/` package's directories, gives each entity a schema with fields, types and validation rules, specifies request and response types per endpoint, and maps every route by method, path, request type and response type. In `BUILD_PLAN_TEMPLATE.md` of riv2025-long-horizon-coding-agent-demo, it is the `api_contract` element.